**Establishing a baseline before cron takes over**

Scheduled runs of the Claude Cookbook's repository reviewer resume an existing Claude Agent SDK session, so one should exist before the first cron cycle. You create it by running the Python script `scheduled_review.py` manually from its service directory, as the user who will own the cron job, since the SDK stores the transcript in that user's home:

```
cd /srv/reviewer && . ./reviewer.env && .venv/bin/python scheduled_review.py /path/to/your/repo
```

The run reviews from scratch, leaves behind the transcript and the `.last_review_session` session file, and confirms success by printing `REVIEW-RUN-COMPLETE: cold`.